A developer at a greenhouse-equipment supplier tends to click through setup wizards quickly and collect credentials afterward. Today he is linking his request-vetting server to Claude, and the habit would cost him.

He is setting up Inference hooks, the Claude Enterprise feature in which an AI security server allows or denies prompts and tool calls before Claude processes them. The first time he saves the endpoint, a webhook signing secret is generated and shown a single time. He has to copy it and store it securely before clicking **Next**. It can't be retrieved afterward, and rotating it is the only remaining option.

His server needs that secret right away. It uses the secret to verify the signature on every request it receives, and that includes the synthetic request sent by **Test connection** in the very next step.